`anthropic.__version__` gives the version of the Anthropic Python SDK that is being used at runtime. Printing it reports the release of the `anthropic` package that the running program has loaded:

```python
import anthropic

print(anthropic.__version__)
```

The value is useful after an upgrade to the latest version, when expected new features are absent and the Python environment is likely still using an older release.